Quality scores for a live sports-commentary generator look strange: some passages credited to `claude-fable-5-2` read as though another model wrote them. The analytics code records the model name from the first event of each stream, `message_start`.

The generator uses server-side fallback, the Claude API beta (header `server-side-fallback-2026-07-01`) that retries a refused request on another model. A fallback can happen partway through a stream. By then `message_start` has already named the requested model, so the name recorded from it is wrong for the text that follows.

The correct place to read the model is the `to.model` field of the last `fallback` block in the response. The developer should use the last block specifically and update the recorded name from it. For a full record, `usage.iterations` lists each model that ran, in order.